**Traffic that doesn't pass through Anthropic**

A job sent to an SSH host or a Modal account, a query to a scientific model endpoint, and a file sent to cloud storage all reach their destination without Anthropic in between. So do calls to external services made by sandboxed code, remote jobs, and local connectors, whether Featured or custom. They leave straight from the member's computer or the organization's own compute, which is how the Claude Science desktop app handles connected services.